The tres-rollup-rules skill in the TRES Finance plugin for Claude Code treats high volume in its HTML proposal report as a good result, never an alarm. Impact badges on proposed rollup rules are green for HIGH, indigo for MEDIUM and grey for LOW. Red is never used for impact; it is reserved for actual problems shown in the validation status. The report also has a skipped table, which includes the candidates that the review gate dropped, with reasons such as "0 matching sub-txs".